Get Plugin Marketplace (`GET /v1/organizations/plugin_marketplaces/{marketplace_id}`), in the Claude API's beta Plugins API, has a rate limit of 300 requests per minute. The limit is counted for the organization the key was created in, or for the parent organization when the key has no organization of its own. It is not a separate allowance for this endpoint: all Plugins API `GET` and validation requests share it. The Plugins API serves Claude Enterprise organizations only and excludes those with HIPAA readiness enabled.